On AKS you do not deploy the `azure-workload-identity` mutating webhook by hand; that chore applies only to non-AKS clusters. The webhook arrives automatically once workload identity is enabled. For pods that will call the Claude API with Entra Workload Identity, you also need the cluster's OIDC issuer URL, which the federated credential uses later. Two Azure CLI commands cover both needs: `az aks update` enables the features, and `az aks show` prints the URL.

```bash
az aks update --resource-group <RESOURCE_GROUP> --name <CLUSTER_NAME> \
  --enable-oidc-issuer --enable-workload-identity

az aks show --resource-group <RESOURCE_GROUP> --name <CLUSTER_NAME> \
  --query oidcIssuerProfile.issuerUrl -o tsv
```